Form mode is one of the two modes of elicitation in the Model Context Protocol (MCP), the other being URL mode. Elicitation is the feature through which a server asks the user for information during an interaction. In form mode, the server asks the client to collect structured data from the user. Its request includes a schema, which the client puts to two uses: building the input form and validating the response.